**Getting Claude Approvals to look again after a fix**

Claude Approvals is the GitHub pull request check that reports who still has to approve. Many of its fixes end with a follow-up step on the pull request, and the step depends on what was repaired.

Three situations call for a new commit. The first is a recently added policy file: once `.claude/approvals.yml` is in the repository's root on the default branch with `version: 1`, a pull request that has had no activity since the merge needs a push. The second begins with Claude's comment "More than one Claude organization is connected to this GitHub account". An Owner or Claude Ship admin of the organization that should run Approvals clicks **Connect** beside the repository's GitHub organization on **Organization settings > Claude Ship**, and a commit follows. The third is a GitHub IP allow list, which makes GitHub refuse requests from unlisted addresses and can leave no check or comment. After an owner of the GitHub organization or enterprise allows all of Anthropic's outbound addresses, push a commit.

Two other situations involve a five-minute wait. After a merged edit to the policy's `findings` key, which lists who can close findings, let five minutes pass, reopen the review thread if it's still resolved, and have a listed person resolve it. Push a fix if the check still doesn't pass. After a fix to a refused policy file merges, allow five minutes and comment `@claude approvals rerun` on every open pull request with a check that hasn't updated. For a fork's pull request, read the change before commenting, and add the full SHA of the latest commit.